Denying a blocked site or command and moving straight to the next prompt takes one shortcut in Claude Code 2.1.353: `ctrl+x d`. Revoking an "always allow" for a site needs no restart in a foreground session, since deleting the rule in `/permissions` ends it at once. Two new questions came with the release. One appears if `/background` would cost a running sandboxed command its network access, and the other seeks approval if a gateway's managed settings enable `sandbox.autoAllowBashIfSandboxed`. The revocation and both questions are changes to Claude Code's sandbox handling.